Cache re-writes happen when a change to a request alters an already cached prefix, so those tokens are written to the prompt cache again instead of being read. Anthropic measured them in August 2026 on a long triage-agent session with Claude Sonnet 5 and the 5-minute cache. Switching from low to default effort at request 12 rewrote 39,000 cached tokens, and adding one tool at request 17 rewrote 60,000. The mid-session arm's re-writes cost $0.23 USD per session at list prices.